"Customer not found" appears whenever reviewers at an accounting firm open a flagged message from their bookkeeping agent. The review tool looks up the user ID in the stored copy, and for this agent the value starts with `sesn_`.

The agent runs in Claude Managed Agents sessions, which changes the Transcript, the readable message copy attached to a Safety Case (Anthropic's request to investigate) in Enterprise Frontier Safeguards (beta). Here `request.metadata.user_id` holds the session's ID, not the firm's own user ID. `request.model` is `claude-managed-agents`, and `response` is `null`. Python code can branch on the model value:

```python
if transcript["request"]["model"] == "claude-managed-agents":
    session_id = transcript["request"]["metadata"]["user_id"]  # sesn_...
```

The tool shouldn't parse `request.messages` to fill the gap. For these messages it contains placeholder text, and the wording can change.